A warehouse software engineer stores depots under codes like `DEP-01`. His Model Context Protocol (MCP) server must let dispatchers choose several depots, and they know them only by city name.

SEP-1330, created 2025-08-11, defines a titled multi-select enum for elicitation, MCP's way of asking the user for input. In TypeScript:

```typescript
export type TitledMultiSelectEnumSchema = {
  type: "array";
  title?: string;
  description?: string;
  minItems?: number;
  maxItems?: number;
  items: {
    oneOf: Array<{
      const: string;
      title: string;
    }>;
  };
};
```

Each option pairs `const`, the enum value (the depot code), with `title`, its display name (the city). One mismatch needs attention: the type puts `oneOf` inside `items`, while the proposal's JSON example of a titled multi-select uses `anyOf` there. SEP-1330 is a Final, historical record, so he checks the current MCP specification, which is authoritative, before choosing a keyword.